**Q: If I tell the agent in the re:Invent 2025 coding demo to write about 50 tests, it will land close to that number, won't it?**

The project's experience says otherwise. The CLAUDE.md of the archived anthropics/riv2025-long-horizon-coding-agent-demo repository reports that test count suggestions are weak constraints: asking the demo's agent for "~50 tests" still produced 210+. That file's configuration as of 2026-02-26 lists the agent's model as `us.anthropic.claude-opus-4-6-v1`.

For cases where the test count must be strictly controlled, CLAUDE.md says enforcement may be required in the harness code, meaning the program that runs the agent, rather than in the prompt. It offers this as a possibility ("may require") and not as a confirmed fix.